The cron `expression` of a deployment schedule, exposed at `items.schedule.cron.expression` by the Anthropic Terraform provider's `anthropic_beta_deployments` data source, is a 5-field POSIX cron expression without extensions. Extended cron syntax is not supported, which rules out seconds or year fields and the special characters L, W, # and ?. Predefined shortcuts such as `@daily` are not supported either.